A headless Linux bot joining a Zoom Video SDK session is given a virtual audio speaker in the quick start of `video-sdk/linux`, a skill in the Zoom plugin in anthropics/knowledge-work-plugins:

```cpp
ctx.virtualAudioSpeaker = new VirtualSpeaker();
```

The other join details sit on the same object. `sessionName` and `userName` hold the two names, and `token` holds a JWT. The example sets `audioOption.connect` to `true`, `audioOption.mute` to `false` and `videoOption.localVideoOn` to `false`. The object `ctx` is a `ZoomVideoSDKSessionContext`, and it is handed to `sdk->joinSession(ctx)`.